Split domains (one verified domain signing in to Claude through several identity providers) has a provisioning prerequisite: every organization under the parent must use SCIM directory sync or invite-only provisioning. A domain can't get a second identity provider while any organization uses just-in-time (JIT) provisioning, or while Microsoft Login is turned on for that domain. The account team is the contact for turning off Microsoft Login or for discussing split domains with JIT provisioning. The feature is in beta for parent organizations enrolled in centralized management, on Enterprise plans and Claude Platform.